**Q: Someone told me one of DoorDash's co-founders quit coding for years and only came back to it because of Claude Code. Is that true?**

Yes, by his own account. Andy Fang, DoorDash's co-founder and CTO, told Claude Code creator Boris Cherny in Anthropic's Office Hours interview that back in 2013 he was writing all the DoorDash code directly himself in a dorm room at Stanford. As the company scaled, he stopped coding. He said: "It wasn't until I was using Claude Code that I actually was shipping production code in our code base again." He summed up the return with the line "So I had a major comeback."